Effort-only system messages (`role: "system"`, `content: []`, `output_config: {effort: ...}`) follow three rules on the Claude API under beta `mid-conversation-output-config-2026-07-01`, on supported models and platforms. First, the new effort applies to later turns. Second, a lone message of this kind is accepted anywhere in `messages`, but it should be added after everything already sent and then kept at that spot. Third, when it comes after a turn made up solely of `tool_result` blocks, the change is deferred until the next user turn that brings new input.